# Code review: an MCP server's Skills declaration and entry

The change under review adds the Model Context Protocol (MCP) Skills extension to a server whose skill directory contains `SKILL.md` and `references/checklist.md`. The server also implements `resources/directory/read`.

**Submitted `server/discover` declaration:**

```json
{"capabilities": {"extensions": {"io.modelcontextprotocol/skills": {}}}}
```

*Blocking.* The `resources` capability is missing. A server that supports Skills MUST declare it alongside the `io.modelcontextprotocol/skills` extension.

*Suggestion.* An empty extension object is valid, but it signals Skills support without directory reading, because the optional `directoryRead` setting defaults to `false`. This server supports `resources/directory/read`, so it can say so:

```json
{"capabilities": {"resources": {}, "extensions": {"io.modelcontextprotocol/skills": {"directoryRead": true}}}}
```

**Submitted `skills/list` entry:**

```json
{
  "uri": "skill://code-review/SKILL.md",
  "frontmatter": {"name": "code-review"},
  "resources": [
    {"uri": "skill://code-review/references/checklist.md", "size": 65}
  ]
}
```

*Fine.* The `uri` field correctly gives the resource URI of the skill's `SKILL.md`.

*Blocking.* `frontmatter` drops `description`. The field holds all YAML frontmatter fields unchanged, including `name` and `description`. Each listed entry is complete, which is why clients do not need `skills/get` for additional metadata.

*Blocking.* The manifest in `resources` has two gaps. It omits `SKILL.md`, and a manifest MUST include that file along with every supporting file. The one item present also lacks `digest`; every file needs its URI, SHA-256 digest and byte size:

```json
"resources": [
  {"uri": "skill://code-review/SKILL.md",
   "digest": "sha256:d2489d6c182e8df9c178563ff9f2eac7998a0c1bb1278c52a7fd5306e4259160",
   "size": 149},
  {"uri": "skill://code-review/references/checklist.md",
   "digest": "sha256:dbab2de7bf7db9cc95cb6ce681c3690b26184db39f75b958a0287ca6d9e24e20",
   "size": 65}
]
```

The alternative value for `resources`, the string `"dynamic"`, is for generated content.